The loop has finished, the last word of a crossword hint is on screen, and the puzzle app's developer is left asking where the whole reply went. The app needs the stop reason and the usage for its logs, and the loop only dealt with individual events.

With the Claude API C# SDK, the answer sits in the aggregator, the `MessageContentAggregator` that collected events while the stream was read. After the `await foreach` loop ends, calling `aggregator.Message()` returns the final `Message` that the SDK built, with its content, tool inputs, stop reason and usage.

```csharp
var aggregator = new MessageContentAggregator();
await foreach (RawMessageStreamEvent streamEvent in client.Messages.CreateStreaming(parameters).CollectAsync(aggregator))
{
    // show the hint as it arrives
}
Message message = aggregator.Message();
```

In this code `parameters` is the `MessageCreateParams` request. Reading the stream again to get the message, for example with `Aggregate()`, would send a new request to the API.